**Key names in the computer toolset's `key` action**

The `key` action of the computer toolset in the Claude beta Messages API presses a key or key-combination given in `text`. A "+" combines modifiers with a key, as in "ctrl+s", "alt+Tab" or "ctrl+shift+Escape". Key names are case-insensitive. Supported common names include "Return", "Tab", "Escape", "Up", "Down", "Left", "Right", "Home", "End", "Page_Up", "Page_Down", "Delete" and "BackSpace".

```json
{"text": "ctrl+shift+Escape"}
```